**Is `null` a valid way to say "use the default" for `injection_location`?**

*My serializer emits `null` for unset fields. This is for a Claude Managed Agents environment-variable vault credential.*

No. An explicit `null` returns 400, whether it's on the whole object or on either field:

```json
{ "injection_location": null }
```

```json
{ "injection_location": { "header": true, "body": null } }
```

Configure the serializer to omit unset fields. `injection_location` chooses whether the secret is substituted into request headers, bodies or both, and a credential must keep at least one location enabled. A create or update that would disable both also returns 400.

You don't have to work out the final state yourself. The response always contains both `header` and `body` with their resolved values, even when your request omitted one of them or the entire object.